**`linked_organization_billing_unavailable` before and after a reply begins**

Timing determines what this `402` code from Claude Platform OAuth linked billing (beta) means:

| When it arrives | Meaning |
| --- | --- |
| Before a reply starts | Anthropic can't bill the customer's organization, for example because it's suspended; no reason is given |
| After Claude has started a reply | Usually the credit ran out, though a suspension can also cut a reply |

A Claude API request that isn't streamed receives HTTP `402` in both cases. Ask the customer to check their Claude account and billing status, and also to buy credits.